**Q: We rely on `PreToolUse` hooks in sessions on our Claude Code self-hosted runners. If a hook times out and never gives an answer, can I see that anywhere?**

Yes, in `claude_code_self_hosted_runner_hook_no_verdict_total{tier,reason,call_refused}`. This Prometheus counter records `PreToolUse` hook runs that failed without deciding a tool call. The `reason` label gives the cause, such as `timed_out`. The `tier` label is `managed` when the hook comes from managed settings, and `call_refused` is `true` when the failure blocked the call. For managed hooks that timed out:

```promql
claude_code_self_hosted_runner_hook_no_verdict_total{tier="managed",reason="timed_out"}
```

Both the runner and the session's child process need v2.1.345 or later. Self-hosted environments are in public beta on Team and Enterprise plans.